User profile creation on the Claude API (`POST /v1/user_profiles`) is rate limited, although an organization can hold any number of user profiles. A user profile represents one end customer. If you create them faster than the limit allows, the API returns a `429` error with a `retry-after` header. Contact your Anthropic account team before registering an existing customer base in bulk, because they can raise the limit for that work.